Picture a TypeScript or PHP loop that copies every one of Claude's replies back into the conversation. One reply fails to match its schema and, on a model later than Claude 5.5, stops with `schema_enforcement_failed`. Left alone, the beta tool runner wouldn't run that reply's tool calls. Once the reply becomes the last message, the runner does run them. Omit the failed turn whenever you edit history through `pushMessages()` or `setMessagesParams()`.